Fen runs the catalog for a menswear site and needs lifestyle photos tagged with the right product name. He isn't sure how to tell Claude which picture is which. The Claude Cookbook's vision best-practices notebook (May 8, 2024) uses order. In one Messages API `user` message, the reference images come first, the target image comes last, and a closing `text` block labels the references in order and asks about the last image. With the model set to `claude-opus-5-5` and three labeled pant images as references, Claude matched the final photo to the Italian Melton Officer pants shown in the second product image. Fen reproduces the layout with the Python SDK.

```python
import base64
from anthropic import Anthropic

client = Anthropic()

def image_block(path):
    with open(path, "rb") as f:
        data = base64.b64encode(f.read()).decode("utf-8")
    return {"type": "image", "source": {"type": "base64", "media_type": "image/png", "data": data}}

message_list = [
    {
        "role": "user",
        "content": [
            image_block("wrinkle.png"),
            image_block("officer.png"),
            image_block("chinos.png"),
            image_block("officer_example.png"),
            {
                "type": "text",
                "text": "These pants are (in order) WRINKLE-RESISTANT DRESS PANT, ITALIAN MELTON OFFICER PANT, SLIM RAPID MOVEMENT CHINO. What pant is shown in the last image?",
            },
        ],
    }
]
response = client.messages.create(model="claude-opus-5-5", max_tokens=2048, messages=message_list)
```